**Where the attachment tool comes from**

Devin, an IT administrator at a logistics firm, is listing the tools that employees' Claude Desktop apps can use with Gmail. He spots one for fetching email attachments and wonders whether Google put it there.

The tool is `download_gmail_attachment`, and Claude Desktop itself adds it to the Gmail server. This happens in deployments on third-party inference that have a `managedMcpServers` entry for Google's Gmail MCP server, on Claude Desktop 19.56994.0 or later. Claude uses the tool to open and save the files attached to an email, up to 12 MB each.

The name matters to Devin when he writes `toolPolicy` rules, which control the tools that Claude may use. His rule for `get_message` already covers the download, and if `download_gmail_attachment` has a rule too, the stricter of the two wins.